# Architecture decision record: desktop automation agent on Claude Opus 5.6

**Context.** Our agent fills in web forms with computer use and currently runs on Claude Opus 4.8 through the Messages API. It consults an advisor model via the advisor tool (beta), names backup models in a `fallbacks` list (beta), and trims old turns to keep the history short. We are adopting `claude-opus-5-6`.

**Decisions.**

*Toolset.* Requests will declare `computer_toolset_20260801`. An earlier computer use tool version can cause a 400 error on Claude Opus 5.6. Adopting this toolset changes the agent loop for code starting from Claude Opus 5, 4.8, 4.7, 4.6, 4.5, 4.1 or Claude Sonnet 5, so loop rework is in scope.

*Advisor.* We will pick a supported advisor. With Claude Opus 5.6 the API rejects Sonnet models, Haiku models and any Opus model older than Claude Opus 5 in that role.

*Fallbacks.* The list will contain permitted fallback models only, since any other entry can produce a 400 error. Our Go service spells the field `Fallbacks`.

*History.* The trimming step edits earlier turns. Claude Opus 5.6 can answer with a 400 error if a request returns thinking blocks alongside modified earlier turns, so requests that carry thinking blocks will send those turns exactly as they were.

**Consequences.** Our debug view prints the advisor's text. Every supported advisor returns its advice encrypted, which affects code written for Claude Opus 4.8, 4.7, 4.6 or Claude Sonnet 5, so that view must be updated before launch.